Helen owns her insurance-software firm's Enterprise plan and suspects that developers open Claude Code but throw away most of what it proposes. She also can't tell whether use is growing or fading.

The Usage tab of Claude Code analytics answers both doubts with five organization-level metrics:

- **Lines of code accepted:** the total lines the team accepted from Claude Code suggestions.
- **Suggestion accept rate:** the percentage of suggestions the team accepts.
- **Activity trends:** a daily view of active users and sessions over time.
- **Lines accepted over time:** accepted lines broken down by day.
- **Top commands:** the Claude Code commands used most often across the organization.

For her first worry Helen reads the accept rate, and for the second she reads activity trends. She finds the tab under Analytics > Claude Code. Its data refreshes daily, so reloading it every hour isn't useful.